**Q: New to the Zoom Video SDK for Web. How does my app notice when someone plugs in a headset, or when their camera permission changes?**

Those are two device events. `device-change` fires when devices are added or removed, and it passes no payload, so the event itself does not say which device changed. `device-permission-change` fires when device permissions change and passes a `name` (`'microphone'` or `'camera'`) along with a `state` (`'granted'`, `'denied'` or `'prompt'`).

```typescript
client.on('device-change', () => {});

client.on('device-permission-change', (payload: {
  name: 'microphone' | 'camera';
  state: 'granted' | 'denied' | 'prompt';
}) => {});
```

Both signatures are listed in the events reference of the Zoom plugin, a partner-built Claude plugin in the anthropics/knowledge-work-plugins repository.